`null` as a `value` in the `limits` array (written `None` in the Python SDK) clears a workspace's override in Claude's Rate Limits API, part of the Admin API. Once the override for that limiter type is gone, the workspace goes back to inheriting the organization's value. If the type had no override to begin with, the entry has no effect. The request goes to `POST /v1/organizations/workspaces/{workspace_id}/rate_limits/{rate_limit_id}`, which isn't available on Claude Platform on AWS.

```json
{
  "limits": [{ "type": "input_tokens_per_minute", "value": null }]
}
```